An engineer on a customer-support bot for a furniture shop wants the last three exchanges spared when the chat is summarized. He searches the Claude API for a setting that says "leave this many turns alone" and finds nothing.

No such parameter exists. In keep-tail compaction, the Claude Platform beta (header `compact-2026-09-04`, select models) that sends recent turns word for word after a summary, the application itself decides what is kept. The developer picks a cut point in the message history. Messages before the cut go into the compaction request. Messages from the cut on are kept and resent after the summary.

For three turns, each one a `user` message and an `assistant` reply, the cut is a Python slice:

```python
KEEP_TURNS = 3
split = -2 * KEEP_TURNS
older, recent = history[:split], history[split:]
```

Only `older` is sent with `compaction={"type": "summarize"}`.